**Code review checklist for `container.skills`: which rules should be on it?** *Several people on our team add Agent Skills to Claude Messages API calls.*

Four checks cover the parameter itself:

1. Every entry has a `type` (`anthropic` or `custom`). It is required.
2. Every entry has a `skill_id`. It is also required.
3. `version` may be absent. When present, it lets you pin the Skill to a specific version.
4. The request lists no more than 20 Skills.

A valid entry can therefore be as short as `{"type": "anthropic", "skill_id": "docx"}`. The rules are identical for Anthropic's pre-built Skills and for custom ones. One further check sits outside `container`: the request's `tools` array must include the code execution tool, since Skills run in its environment.